Halfway through reviewing a quarterly report that Claude wrote for her in chat, a school administrator finds one sentence about attendance that needs shortening. She starts typing "in the third paragraph, the second sentence after the figures" and stops. She also considers copying the report into another program to fix it there.

Neither step is needed. With in-place draft editing, part of Claude's Artifacts feature, she doesn't have to switch apps or describe which paragraph she means. The report is already open beside the conversation, and highlighting the passage shows Claude where the change goes.

She selects the attendance sentence, types that it should be shorter, and Claude edits that spot while the rest of the report stays as it was. Drafts that Claude writes in Cowork work the same way.